**Is the Bundle repository endpoint generally available, or still beta? Who gets it?**

It's beta. Reading and replacing the GitHub repositories on a Claude Tag Bundle belongs to the Claude Tag API, whose beta header is `experimental-claude-tag-2026-10-21`. Only Claude Enterprise organizations can use the Claude Tag API.

A Bundle can give Claude access to GitHub repositories wherever it's attached in Slack. With the API, your own systems manage which repositories the Bundle lets Claude write to and which it lets Claude only read, so that Claude can work with each team's code from Slack. In the Anthropic Python SDK, the methods sit under the beta namespace, at `client.beta.organization.claude_tag.bundles.repositories`.